**Q: `programs.cyber.status` says `active`, but tiers a, b and c all say `inactive`. Bug?**

That combination is valid on a Claude API user profile. The Cyber Verification Program `status` reads `active` in two cases: at least one tier is `active`, or the profile has the program's access to earlier models. Earlier-model access is not a tier, so a profile that has only that access looks like this:

```json
"cyber": {
  "requirements": null,
  "status": "active",
  "tiers": {
    "a": {"status": "inactive"},
    "b": {"status": "inactive"},
    "c": {"status": "inactive"}
  }
}
```

On a response that does not report tiers, the same profile reads `active` with `tiers` `{}`. An `active` status therefore does not prove that any tier applies, so check the tier you need. The `programs` field is present when the request sends no user-profiles beta header.